**Q: I typed `limited` for remote downloads into Claude Desktop's configuration window on each laptop. That locks it, right?**

It doesn't. A `remoteFileDownloads` value entered in Claude Desktop's in-app configuration window stays editable, so the user can switch it to `all` in that same window. The key governs which files users can download from an SSH host or a WSL Code session.

To fix the value, deliver it through device management in a machine-scoped profile or policy, which users can't edit. Update all devices to Claude Desktop 5.1231.0 or later first. If that profile also holds an inference provider or bootstrap key, set the same value in your bootstrap response or the Enterprise Admin Console, since leaving it out there overrides the profile and the key counts as unset.